Money alone cannot turn a timing result into a proven improvement for a Claude API application. Where no eval exists, funds left by an absent developer go toward timing the most promising changes and a cheap check such as comparing old and new outputs on real inputs, and the findings are directions marked "quality not checked". Where an eval does exist, the work becomes a measured search sized to the funds, though a small sum gives only rough magnitudes. Both paths belong to unattended `/claude-api latency-optimize` runs.